**Q: I gather I can skip Box with the legal-clinic plugin and just paste documents in. Is that right, and how would I add Box later?**

Yes, that's right. The `cold-start-interview` skill in Anthropic's `legal-clinic` plugin (GitHub repository anthropics/claude-for-legal) says the plugin works without Box, with you pasting documents instead of pulling them. Connecting Box makes document pulls automatic. The skill's example instructions give a route for each product. In Claude Cowork, go to Settings → Connectors → Add → Box → sign in. In Claude Code, add the Box MCP to your config or via `/mcp`. After adding a connector, you can re-run `/legal-clinic:cold-start-interview` with the `--check-integrations` flag, which repeats only the integration check.